**Lecture notes: laptop, SSH host and build runner**

Three machines need to call the Claude API through `ant`, the command-line tool of Claude Platform. The CLI accepts four kinds of authentication: interactive sign-in, API keys, named profiles and Workload Identity Federation. How a machine is used decides which one fits.

*The laptop.* A person sits at it, so interactive sign-in fits. It is meant for local development and for scripts on your own machine, and it takes one command:

```bash
ant auth login
```

A browser opens an OAuth flow against the Claude Console. The first time you sign in under a profile (the named slot that holds a sign-in), you pick a workspace. Members of several Console organizations pick the organization before that. The token you receive is scoped to the chosen workspace, and the CLI sees nothing outside it. If you know the ID, `--workspace-id wrkspc_01...` chooses the workspace and skips the picker.

*The SSH host.* You are at the keyboard, but the host has no browser:

```bash
ant auth login --no-browser
```

The CLI prints the authorize URL, and the code that the flow returns gets pasted back into the terminal.

*The build runner.* Nobody is present to sign in. CI jobs, servers and containers are non-interactive workloads, and Workload Identity Federation is the method for them.

On the first two machines, the result lands under `$ANTHROPIC_CONFIG_DIR`, a directory whose default location varies by operating system. Each sign-in writes `credentials/<profile>.json`. A companion file, `configs/<profile>.json`, is created when that profile signs in for the first time.